The `strict` flag appears in two parts of an OpenAI-style request, and Claude's OpenAI SDK compatibility layer treats them in opposite ways. Within `response_format`, `strict: true` is mandatory: only `json_schema` with that value is accepted. Within `tools[n].function` or `functions[n]`, the flag is ignored, so tool use JSON is not guaranteed to follow the supplied schema. For strict schema validation of tools, use structured outputs on the native Claude API.